**What does a missing `processed_at` mean on a Claude Managed Agents approval event?**

The approval is only queued. A `user.tool_confirmation` without `processed_at` can still be dropped by the server, so acting on it could mean treating a call as allowed when it never was. Anthropic's TypeScript reference custom tool loop skips such a confirmation entirely.

Its deduplication follows the same field: an event's ID enters the `seen` set only after `processed_at` is set, which lets the processed version of that event through later.

```typescript
if (!("id" in event) || seen.has(event.id)) return;
if (event.processed_at) {
  seen.add(event.id);
} else if (event.type === "user.tool_confirmation") {
  return; // only queued; the server can still drop it
}
```